**`expires_at` on a message batch**

`expires_at` is the field on a Message Batches API batch object that gives the batch's expiry time. In the example output of the Claude Cookbook tutorial published October 8, 2024, produced with the Anthropic Python SDK's beta namespace, it was exactly 24 hours after `created_at`, the creation time. The example batch was created at 2024-10-08 00:23:58 UTC and was set to expire at 2024-10-09 00:23:58 UTC.

```
Created: 2024-10-08 00:23:58.507550+00:00
Expires: 2024-10-09 00:23:58.507550+00:00
```